**Q: So I was deep into a long Claude Code conversation, tried `/fork`, and it replied that the conversation "isn't being saved". I really don't want to lose all this discussion. Is there any way to hang on to it?**

Yes. Run this in the same session:

```
/export
```

The `/export` command keeps a copy of the conversation. It is the step to take whenever a Claude Code command such as `/branch` or `/fork` reports that the conversation `isn't being saved`. The message belongs with Claude Code's session saving warnings, and it tells you not to count on this conversation being stored for you. Exporting is how you preserve it.